`gcloud auth application-default print-access-token` supplies the bearer token in the Google Cloud (Anthropic managed) example for Retrieve a Vault, the beta endpoint that fetches a Claude Managed Agents credential vault. The command's output is placed in the `Authorization` header, next to the version and beta headers:

```bash
curl https://claude.googleapis.com/v1/projects/$ANTHROPIC_GOOGLE_CLOUD_PROJECT/locations/global/workspaces/$ANTHROPIC_GOOGLE_CLOUD_WORKSPACE_ID/invoke/v1/vaults/$VAULT_ID \
    -H 'anthropic-version: 2026-10-21' \
    -H 'anthropic-beta: managed-agents-2026-04-01' \
    -H "Authorization: Bearer $(gcloud auth application-default print-access-token)"
```